`client.getQAClient()` returns the object that handles webinar Q&A in the Zoom Meeting SDK for Web, per the Zoom plugin's webinars reference. It offers `isQAEnabled()`, `askQuestion()` (a second argument of `false` means public), `getAllQuestions()`, and `answerQuestion()`, which only panelists and hosts may use. The events `question-created` and `answer-created` report new questions and new answers.

```javascript
const qaClient = client.getQAClient();
const isQAEnabled = qaClient.isQAEnabled();

await qaClient.askQuestion('What is the pricing?', false);  // false = public
await qaClient.answerQuestion(questionId, 'The pricing is...');  // panelist/host only

const questions = qaClient.getAllQuestions();
```